**Worktree, `prUrlTemplate`, `verbose` and `viewMode` keys in the Code tab**

Several Claude Code settings are bypassed in a local session of Claude Desktop's Code tab:

- `worktree.baseRef`, `worktree.sparsePaths` and `worktree.symlinkDirectories` aren't used for the worktree that the Code tab creates for a session.
- `prUrlTemplate` isn't applied, so pull request links use the pull request's own URL.
- `verbose` and `viewMode` don't set the view, which each user chooses under **Transcript view** in the session menu.

These keys still apply in the terminal and can be left set.